# Policy mods and how Claude Code tests them

A Claude Code mod is code whose hooks handle events such as tool calls. A policy mod is a mod that an organization lists in `prependPlugins`, and it can refuse another mod before that mod loads. Its behavior shows only when another mod is present, so a test needs two ingredients: the policy mod in the right position, and a second mod for it to allow or refuse.

The test kit supplies both. It is a library imported from `claude-code/testing`, and `claude plugin test` runs the TypeScript test files that use it, with no session, sign-in or network.

**Position.** A tier is a mod's place in the order mods run in. The `tier` function, called once at the top of the test file, loads the mod under test as `prepend`, `append` or `builtin`. Policy tests use `tier('prepend')`, which puts the policy mod ahead of every other mod.

**A second mod.** `test` accepts an options object between the test name and the test body. Its `plugins` array holds mods written inline, each an object with a `name` and a `register` function.

```typescript
import { expect, test, tier } from 'claude-code/testing'

tier('prepend')

const reader = {
  name: 'reader',
  register(on) {
    on('tool.call', async ($, e, next) => {
      return { result: 'reader answered' }
    })
  },
}

test('admits a mod that starts no process', { plugins: [reader] }, async ($, on) => {
  on('tool.call', () => ({ result: 'claude code answered' }))
  const out = await $.tool.call({ tool: 'Bash', command: 'ls' })
  expect(out).toEqual({ result: 'reader answered' })
})
```

Here `tier` applies to the policy mod, and `reader` is the mod placed in front of it for judgment.